A new hire is setting up an SSH session to her team's shared server in Claude Desktop, which refused the server's host key, the key that the machine presents over SSH. She tries the same connection with `ssh` in a terminal. It prints a fingerprint and asks whether to continue connecting, and her habit is to type `yes` without reading.

Here the answer depends on a check. She should read which machine `ssh` names, because the key can belong to a jump host between her computer and the server. Then she compares the fingerprint that `ssh` shows with that machine's own and answers `yes` only if they match. If they differ, or she can't check, she shouldn't connect.

After `ssh` accepts the key that she checked, she can try the connection again in Claude Desktop.